**Q: BLOCKED vs FAIL in the Verifiable React sample: what's the difference, and what happens in unclear cases?**

The two verdicts are kept distinct on purpose. In Verifiable React, the todo app in Anthropic's anthropics/cwc-workshops repository, `BLOCKED` means the runner couldn't observe the unit, while `FAIL` means it observed the unit and what it saw was wrong. Both belong to the taxonomy `PASS | FAIL | BLOCKED | SKIP`.

When in doubt, the runner fails. The README justifies this by comparing the cost of each mistake: "a false PASS ships bugs, a false FAIL costs one more look." An unwarranted failure only means checking again, so the runner leans that way.